Claude Opus 4.8 follows the effort parameter strictly, most of all at the low end. Effort is the setting that trades intelligence against token spend. At `low` and `medium`, the model limits its work to what was asked and does not go beyond the request. That helps latency and cost, but a moderately complex task run at `low` carries some risk of under-thinking.